Two pieces of a podcast network's tooling need a newer model. One is a script that writes show notes by calling the Messages API with Claude Haiku 4.5. The other is a guest-research agent hosted in Claude Managed Agents. The developer hoped one checklist would handle both.

They take separate routes. The Claude Haiku 5.5 migration guide is written for Messages API code, so it fits the show-notes script, and since that script starts from Claude Haiku 4.5, only the changes for every starting model apply. Code that calls Claude Haiku 3.5 or Claude Haiku 3 needs an extra set of changes on top. The research agent follows the Managed Agents steps for moving an agent to a new model instead.

Claude can preview the script's breakage without editing it:

```text
/claude-api list what breaks moving to claude-haiku-5-5. Don’t edit code.
```